**Tunnel clients: how many one MCP tunnel may run**

Tunnel clients are the components that connect to a Claude Enterprise MCP tunnel and receive its requests, and there is one for each pod or host. A tunnel may run at most three of them. That maximum covers all installs combined, across every cluster and host, and isn't granted again per install. Every Docker Compose host that you add contributes exactly one tunnel client to the total.